**Seasonal Planner for Etsy: An Overview**

Seasonal Planner for Etsy is a plugin listed in the Claude marketplace on claude.com. It is meant for people who sell on Etsy and want to plan their listings around holidays. Its marketplace page describes three things that a seller can see with it: when to prepare for Christmas, Valentine's Day, Mother's Day, Halloween and other US holidays, which of the seller's listings fit, and which tags to change before and after.

The plugin has two kinds of component. The first is a single connector, named Makebox, which connects to mcp.makebox.ai. The second is a set of five skills, each of which handles one seasonal task and is used for a particular kind of seller request:

1. after-season-cleanup
2. schedule-season-change
3. season-keywords
4. season-tag-plan
5. seasonal-calendar

Of the five, seasonal-calendar is the one that deals with the question of when to prepare. It shows which holidays and seasons an Etsy seller should prepare for now and which come next. The calendar supplies three kinds of date: the date to start, the holiday itself and the clean-up week. A seller who asks what season to prepare for is making the kind of request that seasonal-calendar is intended to answer. The remaining four skills work on keywords and tags, which their names indicate: finding keywords, planning tags, scheduling a change and cleaning up after a season.